**Q: We're usually the ones being sued. Will `/matter-intake` just mark us as defendant without checking with me?**

It isn't meant to. In the litigation-legal plugin of claude-for-legal, the `/matter-intake` skill looks at the `## Side` setting in your practice profile, the plugin's `CLAUDE.md` configuration file. When that setting is `plaintiff`, `defense` or a "both — default X" variant, the skill tells Claude to pre-fill the party role from that default and then confirm it with you. When the setting is `varies by matter`, Claude is told to ask cold, with nothing pre-filled. The skill's instruction on this point is explicit: "Never silently assume a posture the practice profile hasn't set."